`summarize_document()` is the Python function in Anthropic's legal summarization example. It accepts `text` and `details_to_extract`, and defaults to `model="claude-opus-5-6"` (Claude Opus 5.6) and `max_tokens=16000`. Its call to `client.messages.create()` passes a `system` prompt casting Claude as a legal analyst specializing in real estate law, plus one user message containing the instructions and the document. The function returns the first text block of the response. The prompt below is shortened.

```python
import anthropic

client = anthropic.Anthropic()


def summarize_document(
    text, details_to_extract, model="claude-opus-5-6", max_tokens=16000
):
    details_to_extract_str = "\n".join(details_to_extract)
    prompt = f"""Summarize the following sublease agreement. Focus on these key aspects:

    {details_to_extract_str}

    Sublease agreement text:
    {text}
    """

    response = client.messages.create(
        model=model,
        max_tokens=max_tokens,
        system="You are a legal analyst specializing in real estate law, known for highly accurate and detailed summaries of sublease agreements.",
        messages=[
            {"role": "user", "content": prompt},
        ],
    )

    return next(block.text for block in response.content if block.type == "text")
```